**Q: We've run plenty of registry queries by hand. How does the Clinical Trial Forecast skill come up with a group's list of trials when all it has is web search?**

A group is a set of registry queries listed in registry/queries.json. In a run with web search but no registry connector and no web fetch, Anthropic's Clinical Trial Forecast skill tells Claude to run a few searches for the query's condition or drug together with its status and phase. The example that the skill gives is:

```
<condition> phase 3 completed trial NCT
```

Claude then lists only NCT ids, the ClinicalTrials.gov trial identifiers, that appear in the results. An id that no result shows stays off the list.